**Higher token use on edits after switching models**

After a move from Claude Fable 5 to Claude Fable 5.1, a coding agent might spend more output tokens and take longer to rename a single function in a long source file, while the result looks no different. Short files and changes that touch most of a file would not show this added cost. The likely cause is Claude Fable 5.1's greater tendency toward rewriting whole files in place of making targeted edits.